A general-purpose starter agent on `claude-opus-5-5` can be set up from a shell with one curl command. The payload has seven top-level fields: `model`, `name`, `description`, `metadata`, `multiagent`, `system` and `tools`. Here `...` stands for the system prompt text. The command calls Create Agent (`POST /v1/agents`) on the Claude API, which is part of the Managed Agents beta and therefore needs the `anthropic-beta` header shown.

```bash
curl https://api.anthropic.com/v1/agents -H 'Content-Type: application/json' -H 'anthropic-version: 2026-10-21' -H 'anthropic-beta: managed-agents-2026-04-01' -H "Authorization: Bearer $ANTHROPIC_API_KEY" -d '{"model": {"id": "claude-opus-5-5", "effort": "high", "speed": "standard"}, "name": "My First Agent", "description": "A general-purpose starter agent.", "metadata": {"foo": "bar"}, "multiagent": {"type": "multiagent_20261001", "workflows": {"type": "enabled"}}, "system": "...", "tools": [{"type": "agent_toolset_20260401"}]}'
```